When the `expected_last_heartbeat` sent with a heartbeat differs from the heartbeat stored for a self-hosted environment work item, it is possible that a different worker holds the lease. The Claude API's beta endpoint `POST /v1/environments/{environment_id}/work/{work_id}/heartbeat` (Record Heartbeat) signals this mismatch with HTTP status 412. Since the endpoint may return general HTTP errors as well, a client can identify this specific case by reading `error.details.error_code` in the response body, where the value is `heartbeat_precondition_failed`.